**Where the `mcpdo` daemon token comes from**

You don't have to create a token for the daemon of the experimental MCP Inspector client `mcpdo`. With none supplied, whichever command launches the daemon generates one, and the daemon then publishes it to `mcpdod.token`. To supply the IPC token instead, whether for presenting to a running daemon or for starting a new one, put it in the environment variable `MCP_INSPECTOR_DAEMON_TOKEN`.